Mei, a product manager, pastes every abandoned prompt into a shared document before reverting, afraid that the idea will vanish once customers are back on the old wording. Her latest attempt hurt one ticket category, but she still believes in its direction.

On Managed Agents that copy is unnecessary. Agent versions live server-side, and rolling back only changes which version number callers pass. A regressed version 2 therefore still exists after production returns to version 1.

Mei can keep iterating on v2 while production stays pinned to v1. She can also route a small slice of traffic to v2 as a canary, meaning a limited trial on part of the traffic. Sessions for either purpose select v2 explicitly through the beta Python SDK:

```python
client.beta.sessions.create(
    agent={"type": "agent", "id": AGENT_ID, "version": 2},
    environment_id=ENV_ID,
)
```

Production sessions carry `"version": 1` in the same field.